An IT administrator controls which plugin sources the developers in his organization may use with Claude Code. His worry is about plugins that are already on people's machines: do the restrictions apply only when something is first installed, or also when it changes later?

Two managed settings govern plugin marketplaces: `blockedMarketplaces` and `strictKnownMarketplaces`. Claude Code 2.1.117 began enforcing both on four operations, namely plugin install, update, refresh and autoupdate. The rules therefore apply to later and automatic changes as well as to the first install.

He should make sure that his developers run 2.1.117 or later. If his `blockedMarketplaces` list relies on `hostPattern` or `pathPattern` entries, version 2.1.119 matters too, because it carried a security fix so that those entries are correctly enforced.